A market research agent has a home-made branch that notices when a turn pauses before finishing and sends the conversation again to keep it going. The team wonders whether that code is still needed after an upgrade.

The pause shows up as `stop_reason` `pause_turn`; `stop_reason` is the message field that says why a turn ended. In the Claude TypeScript SDK, the tool runner (`client.beta.messages.toolRunner`, the helper that loops over model turns and runs tools) resumes such a turn by itself from `@anthropic-ai/sdk` 0.121.0 onward. On that release or a later one, the team can leave resumption to the runner.

Their per-turn check after `finalMessage()` should let the pause through. When a streamed turn carries a tool call, the loop continues on `tool_use` or `pause_turn` and stops on any other value. Confirm the installed version before deleting the branch.